**Mods and built-in write tools in Claude Desktop on 3P**

A mod's own calls to built-in write tools, the write tools of MCP servers bundled in Claude Desktop on third-party (3P) deployments, are refused by the app. Auto mode, in which a safety classifier normally decides on built-in write calls in a task, does not change this: the mod's calls are refused there too. The exception is a tool that the entry's `toolPolicy` allows.